**Working through a broken Zoom MCP call in order**

Tool discovery comes first when diagnosing a Zoom MCP problem: the client should be able to see the current tools via `tools/list`. Token freshness is checked next, followed by the precise MCP-specific scopes, since adjacent REST scopes are not enough to check. The last step is looking up the meeting or recording again rather than relying on guessed IDs. These four steps form the debugging checklist in the `zoom-mcp` error reference of the Zoom plugin in anthropics/knowledge-work-plugins.